# The startup sequence of a Zoom Meeting SDK app on Windows

An application built on the Zoom Meeting SDK for Windows passes through four stages, according to the zoom-meeting-sdk-windows skill in the partner-built Zoom plugin of Anthropic's knowledge-work-plugins repository. The stages are InitSDK, AuthSDK (which uses a JWT), JoinMeeting, and subscribing to raw data. Two of them report back through callbacks: authentication produces OnAuthComplete, and joining produces onInMeeting.

In the first stage, the skill's example works under `using namespace ZOOM_SDK_NAMESPACE` and fills an `InitParam` structure. It sets `strWebDomain` and `strSupportUrl` to `L"https://zoom.us"`, sets `emLanguageID` to `LANGUAGE_English`, and sets `enableLogByDefault` and `enableGenerateDump` to true. It then calls `InitSDK(initParam)` and checks that the returned `SDKError` equals `SDKERR_SUCCESS`.

The second stage includes `<auth_service_interface.h>` and obtains an `IAuthService*` through `CreateAuthService(&authService)`. The event listener has to be registered with `authService->SetEvent(...)` before authentication begins. After that, the token goes into `AuthContext.jwt_token` and the code calls `authService->SDKAuth(authContext)`.

The callbacks depend on one more piece. The skill warns that they will not fire, including the authentication callback after `SDKAuth`, unless the app runs a Windows message loop. Its example drains pending messages and sleeps 100 milliseconds on each pass:

```cpp
while (!done) {
    MSG msg;
    while (PeekMessage(&msg, NULL, 0, 0, PM_REMOVE)) {
        TranslateMessage(&msg);
        DispatchMessage(&msg);
    }
    std::this_thread::sleep_for(std::chrono::milliseconds(100));
}
```